Getting angle changes in a QuickDesign video takes a clear request, for instance "studio-style multi-cam UGC" or "alternate angles each segment". Without wording that explicit, the camera remains fixed. Where the brief leaves real doubt, the user is shown a structured choice by way of the `AskUserQuestion` tool: Multi-angle (cinematic cuts) or Fixed camera (recommended for documentary UGC). These conditions for Claude are set by the QuickDesign CLI skill, the `quickdesign` skill in the anthropics/claude-plugins-community repository.